**Should I bail out when a Managed Agents stream reports a session error?**

*My Rust loop does `break` on `SessionError`, the way I'd treat any error. A colleague flagged it in review.*

Your colleague is right. A `SessionError` event on a Claude Managed Agents stream (beta) isn't the signal that the run is over. Log `event.error` and go on reading. If the session does give up, it follows with an idle or terminated status event, and those are the events that should end the loop:

```rust
use anthropic::types::beta::sessions::events::BetaManagedAgentsStreamSessionEvents as Event;

while let Some(event) = stream.try_next().await? {
    match event {
        Event::SessionError(event) => eprintln!("Session error: {:?}", event.error),
        Event::SessionStatusIdle(idle) => {
            if idle.stop_reason.kind() != "requires_action" {
                break;
            }
        }
        Event::SessionStatusTerminated(_) => break,
        _ => {}
    }
}
```